# Walkthrough: drafting an Agent Skill for database chores from a blank file

Suppose one Agent Skill (instructions for Claude, kept in `SKILL.md`) must cover running migrations and producing reports.

**Step 1: name it.** `claude-db` is out because `claude` is a reserved word, as is `anthropic`. `DB Chores` is out because only lowercase letters, numbers and hyphens are permitted. `managing-databases` passes.

**Step 2: describe it.** State the Skill's function and the occasions for using it.

```yaml
---
name: managing-databases
description: Runs database migrations and generates reports from data. Use when the user asks to migrate the database or requests a report.
---
```

**Step 3: write the migration with low freedom.** A migration resembles a narrow bridge with a drop on either side and a single safe crossing. Where consistency is critical or order matters, give the exact command and prohibit changes.

````markdown
Run exactly this script:

```bash
python scripts/migrate.py --verify --backup
```

Do not modify the command or add additional flags.
````

**Step 4: write the report with medium freedom.** Here configuration affects behavior, so a Python template with parameters fits.

````markdown
Use this template and customize as needed:

```python
def generate_report(data, format="markdown", include_charts=True):
    # Process data
    # Generate output in specified format
    # Optionally include visualizations
```
````

The three comments mark out the stages without implementing them. Claude is invited to adapt this template, whereas the migration command must stay untouched.